**Model objects and capabilities in the Anthropic PHP SDK**

The `line` field on model objects was added to the Anthropic PHP SDK in version 0.55.0 (2026-10-06). That release also expanded model capabilities with the `disabled` thinking type and with web search and code execution support. Version 0.56.0 (2026-10-07) added lifecycle stage fields and a filter to `/v1/models`. Version 0.59.0 (2026-10-15) added `between_tools` to the thinking types in model capabilities.